**Vault request rejected over my "organization"?**

Claude Managed Agents, `limited` cloud sandbox. My code makes a vault request to the Claude API and gets a 403 about the organization. What triggers that?

**Answer:** Key ownership triggers it. In Claude Managed Agents (beta), when a vault or vault credential request from a `limited` sandbox fails because the API key is owned by another organization, the Claude API answers with status 403 and a message opening with:

```
The organization that sent this request is not allowed from this sandbox.
```

The key can be valid and still draw this response. Move the vault call out of the sandbox. Extra `allowed_hosts` entries won't clear it, and switching to `unrestricted` networking is the wrong fix.